A procurement manager at a logistics firm has been asked whether any real companies have paid for their data or hosting vendors out of money already promised to an AI provider. She wants named examples before she raises the idea internally.

Anthropic published three on September 23, 2026, in an article titled "How CodeRabbit, Power Digital, and ThoughtSpot scale with Snowflake and Vercel on Claude Marketplace." Claude Marketplace lets companies with an Anthropic commitment put part of it toward partner tools. In the article, CodeRabbit expanded its plan with Vercel, which companies use to run their apps, through Claude Marketplace. Power Digital and ThoughtSpot expanded their capacity on Snowflake, which stores and analyzes data, using their existing Anthropic commitments. She can therefore cite one Vercel case and two Snowflake cases, while noting that the article described this way of buying as a limited preview.